**Porting our Activity Feed reader to Claude Platform on AWS. Same Compliance API key, different URL?**

The authentication changes too. On Claude Platform on AWS, each request is signed with your AWS credentials, and a Compliance API key isn't used. The Compliance API Activity Feed, which carries the `anthropic_access` events from Access Transparency, is read with a `GET` over HTTPS:

```http
GET /v1/compliance/activities
Host: aws-external-anthropic.{region}.api.aws
anthropic-version: 2023-06-01
```

Replace `{region}` with the region of one of your workspaces. The snippet shows the path, host and version header only, so add the AWS signature before sending it.